**Briefing: Claude Startup Webinars**

*What it is.* Claude Startup Webinars is a series of live sessions, held monthly, for Claude Startups members. It appears among the webinar series in Claude Resources on claude.com, an area that also holds articles, guides and videos.

*Who presents and on what.* Once a month, the Anthropic team and partners take one topic that startups are working through and go deep on it. Anthropic describes the range of subjects as running "from evals to keeping costs in check." Evals, short for evaluations, are tests that measure how well a model or an AI system performs a task.

*How a session runs.* Every session has two parts in a fixed order. A short presentation comes first, and live Q&A (questions and answers) follows it.

*An example from the schedule.* For November 9, 2026, the series listed a webinar titled "Evals for AI Agents: How to Get the Most Out of Every New Model." Its title falls on the evals end of the range that Anthropic gives for the series, and it ties evals to two things: AI agents and the arrival of new models.

*Summary.*
- Audience: Claude Startups members
- Frequency: once a month, live
- Presenters: the Anthropic team and partners
- Format: a short presentation, then live Q&A